`tasks_assignee:read`, `tasks_assignee:read:admin`, `tasks_assignee:write` and `tasks_assignee:write:admin` are Zoom's classic OAuth scopes for the assignees of a task. The two read scopes are associated with "Get assignees of a task". The two write scopes are associated with "Add assignees to a task" and "Remove Assignee from task". All four sit in the Tasks category of the scope reference in the Zoom plugin of Anthropic's knowledge-work-plugins repository.